A freelance developer wires a chat window to a Claude Managed Agents session and finds that the first moments of a reply sometimes never show up. His code sends the user's message and only afterwards starts listening for events.

The order should be reversed. A session's event stream, opened with `events.stream()`, only delivers events emitted after it opens. If `events.send()` goes first, the agent's turn can begin before anyone is listening, and the start of the turn can be missed.

Anthropic's Chat SDK × Claude Managed Agents quickstart (`managed-agents/chat-sdk` in `anthropics/claude-quickstarts`) follows the rule "stream first, then send" in `src/managed-agents.ts`:

1. Open `events.stream()`.
2. Call `events.send()`.

With the stream already open when the message is sent, the beginning of the turn falls inside what the stream delivers.